**Q: I keep seeing `Container` and `ContainerSkill` among the Claude Messages API types. What's the difference between them?**

The first describes a container, and the second describes a skill loaded in one. The `Container` object holds information about the container used in the request, and it relates to the code execution tool. `ContainerSkill` represents a skill that was loaded in a container, and it is a response model. To find details of the container that a Claude Messages API request used for code execution, look at `Container`. For a skill that was loaded there, the matching type is `ContainerSkill`.